Every Friday, a team lead at an agricultural sensor maker scans git history by hand, guessing which commits and pull requests came through Claude Code. The Claude Code Analytics API, reached with Admin API credentials, reports those counts in the `core_metrics` object of each record:

```json
"core_metrics": {
  "num_sessions": 5,
  "lines_of_code": { "added": 1543, "removed": 892 },
  "commits_by_claude_code": 12,
  "pull_requests_by_claude_code": 2
}
```

`commits_by_claude_code` counts git commits created through Claude Code's commit functionality, and `pull_requests_by_claude_code` counts pull requests created through its PR functionality. `lines_of_code.added` and `lines_of_code.removed` total the lines Claude Code added and removed across all files. `num_sessions` is the number of distinct sessions started by the actor, meaning the user or API key. An actor may have several records in a day, so the lead adds them together, and a week needs one request per day.